A `400` on an edit to a Bundle can point to the Bundle or the organization behind it. In the Claude Tag API, which is a beta limited to Claude Enterprise organizations, such edits cover instructions, repositories, plugins, credentials and domain entries. If the response's code is `cmek_not_ruled_out`, `cmek_operation_unsupported`, `bundle_attachment_not_supported` or `bundle_on_call`, the failure is one of the four Bundle errors.